Claude 3.5 Sonnet, acting as the judge in the recorded run of the Claude Cookbook guide "Retrieval augmented generation" (July 2, 2024), graded answers on substance. It marked an answer from Claude 3 Haiku correct when that answer carried the same core information as the reference answer and contradicted none of it. Added detail did not count against an answer, and neither did added code examples. A minor omission was also tolerated: one answer passed with the right release date and features even though it left out the names of the Usage, Cost and Rate Limits tabs.